**Saving the final reply from the main agent and its helpers**

Hana's data-cleaning pipeline uses the TypeScript Agent SDK, with a main agent and several helper agents. She wants the last thing each one said when it stopped, and she would like one function to cover both cases.

The `Stop` and `SubagentStop` hook events share most of their input. `StopHookInput` carries a boolean `stop_hook_active` and three optional fields: `last_assistant_message`, `background_tasks` (a `BackgroundTaskSummary[]`) and `session_crons` (a `SessionCronSummary[]`). `SubagentStopHookInput` has the same fields and adds the required strings `agent_id`, `agent_type` and `agent_transcript_path`.

```typescript
function saveLast(input: HookInput) {
  if (input.hook_event_name === "Stop") {
    console.log("main:", input.last_assistant_message ?? "(none)");
  } else if (input.hook_event_name === "SubagentStop") {
    console.log(input.agent_id, input.last_assistant_message ?? "(none)");
    console.log("transcript:", input.agent_transcript_path);
  }
}
```

The `??` fallback is needed in both branches because `last_assistant_message` is optional.